**Does a null setting mean Claude Tag has nothing configured for my Slack workspace?**

*"I fetched our workspace from the Claude API and `model` came back null inside `settings`. So there's no model at all, right? Did someone wipe it?"*

A null there doesn't mean that. When you call the beta Get Slack Workspace endpoint (`GET /v1/organizations/claude_tag/slack_workspaces/{id}`) without the optional boolean query parameter `include_inherited`, or with it set to `false`, `settings` reports only the values stored on the workspace itself. Null in that view says the workspace hasn't set the value and inherits it instead.

To see what actually applies after the organization's Slack defaults are factored in, repeat the request with `include_inherited=true`. In that mode a settings level that can't be read makes the request fail with HTTP 503.